**Q: So to tell whether a substitute model answered my request on Claude's beta Messages API, I can just look for the fallback entry in the iterations list?**

That's right. Server-side fallback is an opt-in retry on one or more substitute models when the requested model declines for policy reasons. Whether a fallback model served the response is signalled by the presence of a `BetaFallbackMessageIterationUsage` entry in `usage.iterations`, the per-iteration token usage breakdown. That entry marks the iteration that completed the returned message when a fallback model produced it. Plain `message` entries are not the signal, because declined attempts and the serving model's earlier tool-loop iterations are both reported as `message`. Scan the array for the fallback entry itself.